**I review tool usage before adopting a plugin. Which Slack tools does the `summarize-channel` command call, and in what order?**

It names three tools, used in this sequence:

1. `slack_search_channels` finds the channel ID for the channel name you supplied.
2. `slack_read_channel` reads the channel's recent messages.
3. `slack_read_thread` reads the contents of threads that have replies.

The command belongs to the partner-built Slack plugin in Anthropic's GitHub repository anthropics/knowledge-work-plugins, and these steps are the instructions that it gives Claude. The third tool is conditional, since it applies only to messages that have threads with replies. The remaining steps of the command concern how the summary is written, and they name no further tools.